# Worked Example: Tracing an Interrupt in a Multiagent Bedrock Session

An engineer runs a multiagent Managed Agents session on Amazon Bedrock and notices that all of its work paused, although only one subagent was meant to stop. The beta List Events endpoint shows what happened.

**Reading newest first.** Results are sorted by `processed_at`, and the default `order` is `asc`. Since the problem is recent, the engineer reverses it:

```http
GET /anthropic/v1/sessions/{session_id}/events?order=desc&limit=100
```

**Separating status levels.** Session-wide status appears as `session.status_running`, `session.status_idle`, `session.status_rescheduled` or `session.status_terminated`. Each thread has matching types: `session.thread_status_running`, `session.thread_status_idle`, `session.thread_status_rescheduled` and `session.thread_status_terminated`. The remaining session types are `session.error`, `session.updated`, `session.usage` and `session.thread_created`. The engineer finds no `session.error` and keeps reading.

**Finding the cause.** The list contains this event:

```json
{
  "type": "user.interrupt",
  "id": "sevt_01ABCDEFGHJKLMNPQRSTUVWX",
  "sent_by": null,
  "processed_at": "2025-06-01T09:14:00Z"
}
```

A `user.interrupt` pauses agent execution and hands control to the user. This one has no `session_thread_id`, so it reached every non-archived thread of the multiagent session. In a single-agent session it would have affected the primary thread alone. Naming the subagent's thread would have confined it to that thread.

**Avoiding a false analogy.** The engineer had assumed that a missing `session_thread_id` always means the primary thread. That reading holds for `user.tool_confirmation` and `user.custom_tool_result`, where the server sets the `sthr_` id of the subagent thread it routed to and omits the field for the primary thread.